`max_tokens: 0` turns a repeat of the previous request into a prompt cache keep-alive on Claude Fable 5.2, Claude Fable 5.1 and their Mythos counterparts. Send it while idle, shortly before the 5-minute entry would expire. It refreshes the entry's timer and bills only a cheap cache read, with no output tokens. These models reject the setting alongside `stream: true`, alongside structured outputs, and in Message Batches.

```json
"max_tokens": 0
```